**`"asSpelled"` and `"normalize"` in srt**

`"asSpelled"` and `"normalize"` are the alternatives to the default `"refuse"` for `network.ambiguousRequestTarget` in the Anthropic Sandbox Runtime (srt). `"asSpelled"` forwards the client's spelling, and the caller takes on that its `filterRequest` holds for every reading an upstream may make: `/public/../admin` is `/admin` to one that resolves it. It needs Node, or Bun 1.4 or later, because an older Bun's HTTP client resolves dot segments on the way out. `"normalize"` forwards the normalised target. A signature covering the path then no longer verifies, and an upstream that takes paths literally acts on another resource than the client named.